**What is Claude told to do in /policy-lookup when the handbook doesn't cover a question, or when it turns legal?**

The policy-lookup skill in Anthropic's human-resources plugin sets three guardrails, and two of them address these cases. For a missing policy, the instruction reads: "If no policy is found, say so clearly rather than guessing". For legal or compliance questions, Claude is told to recommend consulting HR or legal directly. The remaining guardrail concerns citation: Claude is instructed always to cite the document a policy comes from and the section within it. The skill lists all three under the label "Important guardrails".